A customer-managed encryption key is a key held in your own key management service (KMS). When your default workspace uses one, it applies to Claude API organization webhook endpoints (beta), which Anthropic stores in that workspace. Its coverage is limited to three values per endpoint: `name`, `description`, and the signing secret used to verify deliveries. Anthropic doesn't encrypt the remaining fields, such as `url`, with your key.